On his second day at a biotech company, Kenji notices a new entry in his Claude sidebar bearing the company's name. He wants to find out how purchase requests work without interrupting his manager again.

The entry is Claude enterprise search, a project for Team and Enterprise plans that searches the organization's knowledge. For first-time use, Kenji clicks the "Ask {org name}" project in the sidebar and follows the guided onboarding flow, which connects him to recommended services. He then authenticates with the services he wants to search, such as Slack, Google and Microsoft 365. Connecting only one would limit what comes back: the more connectors he enables, the more comprehensive his search results will be. With authentication finished, he can start asking Claude questions about the organization's knowledge.